Priya maintains a weather data server for a farming cooperative's assistant, and colleagues keep messaging her to ask what a given address pattern returns and in what format. In the Model Context Protocol (MCP), a resource template is a parameterized URI for flexible queries, and it can include metadata such as a title, a description and the expected MIME type. That metadata makes the template discoverable and self-documenting. She defines hers like this:

```json
{
  "uriTemplate": "weather://forecast/{city}/{date}",
  "name": "weather-forecast",
  "title": "Weather Forecast",
  "description": "Get weather forecast for any city and date",
  "mimeType": "application/json"
}
```

A client that calls `resources/templates/list` receives template definitions like this one and can see what the template provides, which parameters it takes and that it returns JSON. Users can then get a forecast for any city and date combination.